The By product table on the Claude for Government Analytics page breaks usage down by the Claude product it came from. Its Claude Desktop row combines Chat and Cowork activity. Its Claude Code row holds use of the standalone Claude Code command-line tool together with Code sessions in Claude Desktop, because those sessions run on Claude Code. A separate By model table lists each model used in the selected time window.